The Deel plugin for Claude covers five kinds of work, according to its listing in the Claude marketplace: managing contracts, tracking payments, handling time-off, running payroll calculations and querying HRIS (human resources information system) data. The listing says that all five are done in natural language. The plugin works by connecting Claude to the user's Deel account.